**Early access is requested per call**

Some Claude API capabilities can be used ahead of their arrival in the standard API. A request opts in by naming the capability in `anthropic-beta`, and this route covers new model capabilities as well as experimental features. Calling a private Model Context Protocol server through MCP tunnels on Claude Platform, now in research preview, is one case: a Messages API request can send `mcp-client-2026-11-21` to do it. Values of this kind are called beta headers.